**Q: I'm new to this. Is there a Claude tool that teams point at their code to look for security holes, and was Anthropic going to demonstrate it anywhere?**

The product is Claude Security. Security teams use it to scan their codebases for vulnerabilities and to review suggested patches. Anthropic announced that its webinar "The State of Cybersecurity: What Frontier AI Changes for Security Leaders," scheduled for Nov 5, 2026, would show how teams do this, with the stated aim that attendees could start fixing vulnerabilities right away. The webinar's list of learning points also included practical first steps for managing vulnerabilities with Claude, running from scanning code to reviewing the suggested patches.